An insurance broker's pipeline opens a ticket for each problem found in its plugin collection, and it avoids duplicates by comparing the wording of error messages. The team wants a sturdier key than free text.

Marketplace validation reports in the Claude Enterprise Plugins API, returned by `validate_repository` and `validate_archive`, give every finding a stable code. `manifest_error_code` is set when nothing could be validated. Each `plugin_errors` entry, a plugin that a synchronization would skip, has an `error_code`, and so does each warning:

```json
{
  "name": "deploy-helper",
  "error": "The plugin has a top-level bin/ directory.",
  "error_code": "marketplace_sync_bin_directory_not_allowed"
}
```

The pipeline can key tickets on `name` plus `error_code`. For a plugin with several problems, `error_code` belongs to the first problem only, while `error` joins all the messages, so the ticket body should include the full `error` text.